**Order of operations: editing a PowerPoint template with the pptx skill**

A `.pptx` file is a ZIP archive of XML, and the pptx skill in anthropics/skills has Claude edit existing decks by unpacking them. The sequence runs as follows.

**First: choose layouts.** `python scripts/thumbnail.py template.pptx template-thumbs` writes a labeled grid of every slide to `template-thumbs.jpg`, split into `template-thumbs-N.jpg` past 12 slides. The grid serves template analysis only and is not for visual QA. Always supply the second argument, named after the deck; its default, `thumbnails`, lets a second deck in the same directory silently overwrite the first deck's grids. The script accepts only `.pptx`, so a `.potx` is copied to a `.pptx` name beforehand.

**Second: unpack** the deck into `unpacked/`.

**Third: finish the structure.** Duplicate slides with `scripts/add_slide.py`, reorder or delete them by editing `<p:sldIdLst>` (the slide list) in `ppt/presentation.xml`, then run `scripts/clean.py unpacked/` to remove orphaned slides, media and rels.

**Fourth: edit content** in `ppt/slides/slideN.xml`. This comes after the structural work for two reasons. `add_slide.py` copies a slide file verbatim, so a duplicate made after editing carries the edits along. And `clean.py` deletes any slide absent from `<p:sldIdLst>`, even one you just wrote.

**Fifth: repack and validate.**

```bash
python3 -c "import sys,zipfile; zipfile.ZipFile(sys.argv[1]).extractall('unpacked')" deck.pptx
python scripts/add_slide.py unpacked/ slide2.xml --after slide2.xml
python scripts/clean.py unpacked/
(cd unpacked && rm -f ../out.pptx && zip -XrDy ../out.pptx .)
python scripts/office/validate.py out.pptx --original deck.pptx
```

The zip command runs from inside the directory, and the old `out.pptx` is removed first because deleted parts would otherwise survive in the archive.